No code, infrastructure or build steps are involved in these Claude plugins, because each component is a markdown or JSON file. The manifest is `.claude-plugin/plugin.json`, tool connections go in `.mcp.json`, explicitly invoked slash commands sit in `commands/`, and domain knowledge that Claude uses automatically lives in `skills/`. That layout is shared by all plugins in Anthropic's GitHub repository anthropics/knowledge-work-plugins.